**Questions and answers: what security leaders were to learn at Anthropic's Nov 5, 2026 cybersecurity webinar**

*What was the event called, and when was it set to run?*
Its full title was "The State of Cybersecurity: What Frontier AI Changes for Security Leaders." Anthropic set it for Nov 5, 2026, in a 30-minute slot from 9:00 to 9:30 AM PT.

*Who was it meant for?*
The intended audience was CISOs (chief information security officers) and security leaders. Anthropic described it as a briefing on attackers' current capabilities with AI and on adjusting a security program so that it keeps pace.

*Which program changes were on the agenda?*
One announced topic was how to update a security program for faster attacks. Anthropic named two elements of that update: SLAs, or service-level agreements, and incentives that encourage teams to scan for vulnerabilities.

*Did the session involve an Anthropic product?*
Yes, it involved Claude Security, which teams use to scan their codebases for vulnerabilities and to review suggested patches. Attendees were told that they would see how teams do this, so that they could "start fixing vulnerabilities right away."

*What hands-on guidance was promised?*
The announcement listed practical first steps for managing vulnerabilities with Claude. Those steps were described as running from scanning code to reviewing the patches suggested for it.